Four kinds of trouble at an OTLP endpoint tend to show up as different status codes when the Claude API fails to deliver OpenTelemetry spans. An incorrect authentication header is the likely story behind 401 or 403. A bad path in the **OTLP endpoint URL** or **Traces endpoint URL** suggests 404. Overload, rate limiting, or an error at the endpoint goes with 408, 429, or 5xx. A refusal, perhaps over request size or format, matches the remaining 4xx codes. The Claude Console reports each of these as an "HTTP error".